**Spelling out "no thinking" for a photo captioner's second try**

A stock-photo site writes captions with claude-sonnet-5-6 and never includes a `thinking` field. For retries after a refusal, the developer wants to state explicitly that the fallback model shouldn't think, but worries about altering the request.

Fallback credit, the Claude Platform beta in which a retry redeems a refusal's token, lists `thinking` among the fields that must match. One addition is permitted: if the refused request left `thinking` out, the retry can send this.

```json
{
  "thinking": {"type": "disabled"}
}
```

There is one exception. A token from a `server-side-fallback-2026-07-01` request lets the retry leave out a field whose value the fallback model rejects, such as `output_config.task_budget`. A retry that drops a field under that rule can't also add the disabled setting, so it keeps `thinking` absent.